Building a complex custom Claude skill in one go is the approach to avoid. A first version should be plain Markdown instructions in the skill.md file, with complex scripts (executable code files) added later. Sample inputs paired with sample outputs belong in that same file, because they show Claude what a successful result looks like. Every significant change should be followed by a test. Anthropic sums up these habits as starting simple, using examples and testing incrementally.